When a marina's developer created the connection for her berth-booking MCP server in the Claude Console, she left the automation option off. Now she wonders whether she has to start over.

She doesn't. MCP tunnels on Claude Platform, in research preview, have a Docker Compose install called "Without programmatic access". It is meant for tunnels where **Set up programmatic access** wasn't turned on, and also for local development and testing.

In this flow she does the provisioning herself: she copies the tunnel token from the Console, generates a CA and server certificate with `openssl` (1.1.1 or later), and registers the CA in the Console. Her `docker-compose.yaml` therefore has no `setup` service. It defines just two services, `cloudflared` and `mcp-proxy`, and gains a third, `hello-mcp`, only if she appends the sample MCP server.